A chief of staff at a consulting firm is comparing two options in Claude Enterprise. Some consultants opened personal Claude accounts on the firm's domain. She doesn't want those accounts closed; she only wants to stop work Slack and Asana from being linked to accounts outside the company's organization.

Domain claiming is the wrong fit, because it closes existing personal Claude accounts on the domain and lets each person bring what they can into the Enterprise workspace. The setting "Restrict verified-domain connectors to your enterprise" matches her goal. It leaves Claude accounts where they are, and makes it so that only Claude accounts in the Enterprise organization can connect supported connectors using an email address on a verified domain. It needs at least one verified domain and affects only new connection attempts.